**Q: How do I make Claude Code run in its own git worktree? And can a subagent do it too?**

Both cases are covered. Worktree isolation, the Claude Code mode that runs Claude in a separate git worktree under `.claude/worktrees/`, has two switches. The first is the `-w` flag:

```
claude -w
```

The second applies to subagents, the specialized assistants that handle a delegated task in their own context window and return a summary to the main conversation. Add this setting to the subagent's config:

```
isolation: worktree
```

With either switch, the edits land on a separate branch in a separate directory.